**When the Test users list disappears again after an edit**

The **Test users** list vanishes from the Claude Console, the $50 USD testing rules for spend caps end, and every eligible customer regains the ability to link: these mark Anthropic's approval of a change to a live Linked billing app. If linking is still for test users alone and the testing cap rules still hold after the review ends, the change was turned down and the status shows **Not approved**. Linked billing is in the Claude Platform OAuth beta.